When the Anthropic Terraform provider (public beta) retrieves a vault of agent credentials through `anthropic_beta_vault`, the `anthropic-beta` header can draw values from three places. The value `managed-agents-2026-04-01` is included every time. Any `betas` set on the provider itself are sent as well. Further values can be listed on the data source, in its one optional argument, a List of String that is also named `betas`.

```hcl
data "anthropic_beta_vault" "credentials" {
  vault_id = "<unique identifier of the vault>"
  betas    = ["<first value>", "<second value>"]
}
```